The Permission rules dialog is part of the Claude Code VS Code extension as of version 2.1.269. It lists permission rules, and it can add or remove rules in user, project and local settings. Some rules cannot be modified from the dialog: startup-option rules, session-only rules and managed rules stay read-only.